Before each visit to a solar installer's quoting tool, the app re-uploads roof-layout files and pastes a recap of the last chat, because its developer assumes the agent starts from zero every time.

That repetition is unnecessary with Claude Managed Agents, currently in beta. Two things carry over when an idle session resumes. The first is the conversation history, which stays until you delete the session. The second is the sandbox, the environment that holds the agent's files and tools. When the session goes idle, the platform checkpoints it, and the checkpoint holds the full sandbox state: the filesystem, installed packages, and any files the agent created.

The two have different lifetimes. Sandbox state is preserved for only 30 days after the sandbox is created. A quote revisited in week two finds its layout files in place, while one revisited in week six has the conversation but a fresh sandbox.